# Why a Lower Claude API Bill Is Not Yet a Saving

A drop in spend has two possible explanations: the same work is being done more cheaply, or worse work is being done. Only a check on output quality separates them. In Claude API cost optimization that check is called the quality bar, and it is the project's eval, test suite, or outcome checks for its LLM calls.

How much evidence a change needs depends on its kind. Free wins are prompt caching, input hygiene, loop hygiene, output hygiene and batch processing. They lower cost without lowering output quality, so a project with no eval can still have them proposed. Tradeoffs are budgets, effort, model choice and multi-model architectures. Each alters what the model can do, so each waits for an eval before it is applied.

Manual review sits between having an eval and having nothing. A developer who inspects outputs personally can use that inspection to accept or reject a free win such as a caching change. The same inspection never authorizes a tradeoff such as reduced effort or a different model.

An eval can also serve a second purpose. When no free history is available for a cost-per-task baseline, running the eval and rolling up its `usage` tokens per task produces one. A project without an eval can replay a representative sample of real requests for the same measurement. Either run is billed as real API usage, so its expected cost is estimated beforehand from token estimates and live pricing, and the developer approves it before it starts.